**Code review: a Python estimator meant to match Anthropic's benchmark costs**

The author wants our agent's costs to be comparable with Anthropic's internal agentic-coding benchmark, including runs where an executor model consults an advisor model. The submitted function uses our own log fields:

```python
def run_cost(loop_requests, advisor_calls, rates, solved):
    total = 0
    for r in loop_requests + advisor_calls:
        total += r.prior_tokens * rates.cache_read
        total += r.new_tokens * rates.cache_write_5m
    return total / solved
```

**Comment 1: the agent-loop rule is right.** The benchmark prices usage as a customer's organization is metered, at list prices. A loop request's prior prompt is a cache read, and its new tokens are a 5-minute cache write. Keep `rates` per model, since cache-read prices differ between models.

**Comment 2: advisor calls are in the wrong loop.** In the benchmark an advisor call uses no cache and is priced from its recorded tokens. This line item is large: in August 2026, consultations with a pre-release Claude Fable 5.1 cost $2.47 USD of a $6.21 USD attempt. The Claude Opus 5 executor spent $1.26 USD less than it did alone at its default, which paid for about half of that advice, and the pairing was then the most accurate configuration measured.

**Comment 3: wrong divisor.** Benchmark costs are per attempt, so divide by attempts. Record our conditions next to theirs: 370 repository tasks, grading by the repositories' own tests, a plain API agent, a 128,000-token output cap.

**Comment 4: report consultation counts.** They are the pairing's latency cost, about one or two extra frontier-model calls on each task's critical path. For reference, the August pairing averaged about two per attempt, and the Claude Opus 5.5 pairing requested 1.39 and received 1.35.